The resumption token of Resumable Messages (beta, Claude API) has no fixed length. It grows with the incomplete block of the Claude turn that it continues, and it counts toward the request size limit when the resuming request sends it. For that reason an application should not keep it in a database column or a header that has a size limit.